**Q: My Claude Max plan gives my Console organization free API credits every month. Since that isn't money I paid, it doesn't eat into my spend cap, right?**

It does count. The monthly API credits that come with Claude Max, Ultra, and Team plans leave Claude Platform rate limits and spend limits working exactly as before. Any Claude API usage that those credits pay for is added toward your organization's monthly spend cap, the ceiling on how much the organization can spend in a calendar month. When you estimate how close you are to the cap, include the requests covered by your Max credits along with the ones paid from purchased credits.